With `data/ca.crt`, `data/ca.key` and the extension file `data/tls.ext` ready, a campground's developer still lacks the certificate that the proxy for her site-availability MCP server will present.

In the manual install of MCP tunnels on Claude Platform (research preview), two `openssl` commands produce it. The first makes the key and a certificate signing request (CSR); the second signs the request with the CA for 90 days.

```bash
openssl req -newkey rsa:2048 -nodes \
  -keyout data/tls.key -out /tmp/server.csr \
  -subj "/CN=${TUNNEL_DOMAIN}"
openssl x509 -req -in /tmp/server.csr \
  -CA data/ca.crt -CAkey data/ca.key -CAcreateserial \
  -out data/tls.crt -days 90 \
  -extfile data/tls.ext
chmod 644 data/tls.key
```

`TUNNEL_DOMAIN` holds the tunnel's domain. The closing `chmod` is needed: the proxy container runs as non-root UID 65532 and reads the key through a bind mount, and it cannot open a host-owned file that lacks the world-read bit.